# How Claude Tag channel sessions reach the network

When Claude works in a Slack channel through Claude Tag, its session starts with outbound network access denied by default. An ordinary HTTP request can therefore fail, and Claude reports that a host isn't allowed, that a network request was blocked, or that it can't fetch a page.

For requests that go through Agent Proxy, a host is reachable when one of two things allows it. The first is a connector or an allowed domain that applies to the channel. The second is the network access setting of the environment on which the scope's sessions run. Agent Proxy blocks every host that neither of these allows.

Domains suit the case where a command such as `curl` needs particular hosts. An admin adds each host as a domain that applies to the channel, for example through **Add > Domain** on the page of a bundle (a grouping of access items) that applies there. A service that carries credentials should be set up as a connector instead.

Claude's built-in fetch tool is a different case. In an Anthropic-hosted environment, the message "blocked by the network egress proxy" comes from that tool, and neither a domain entry nor a connector clears it. The channel needs an environment that allows the host.

Web search stands apart from all of this and works regardless of network access. That explains an apparent contradiction: Claude can answer a question from search results and still fail to fetch the same page. Turning on web search in claude.ai admin settings doesn't open network access for channels.

After adding a domain or changing the environment, test in a new thread.